`execute_zapier_read_action` and `execute_zapier_write_action` are the two tools in the Zapier MCP server tool set that run actions. According to the build-connector skill's Zapier reference in Anthropic's Small Business plugin, `execute_zapier_read_action` runs a search or read action. `execute_zapier_write_action` runs a write or create action, and it carries real, often irreversible side effects.